**The tool server is fixed, but the login server isn't**

Nadia added cross-origin headers to her brewery's sales MCP server and left the login service untouched. Sales staff using Claude for Excel on Amazon Bedrock still can't sign in to the connector.

For a connector that users sign in to from the Claude for M365 add-ins on third-party platforms, the authorization server needs CORS too, because requests come from `https://pivot.claude.ai` in the browser. The rules differ by endpoint:

- **Metadata and token endpoints** return `Access-Control-Allow-Origin`. The browser sends no preflight for these requests.
- **The registration endpoint** returns `Access-Control-Allow-Origin`, answers the preflight, and allows `content-type`. If it is on the MCP server's own origin, it also allows each name in the entry's `headers`.

Nadia's registration endpoint shares the MCP server's origin, and her `mcp_servers` entry sets `discover: true` with an `X-Api-Key` header, so she allows both `content-type` and `X-Api-Key` there.